`cache_creation_input_tokens` and `cache_read_input_tokens` are two fields on the `usage` object of a message returned by the Anthropic Ruby SDK. They are the values to read when verifying prompt cache hits on the Claude API. Both are reached from the response of `client.messages.create`, stored here in the variable `message`.

```ruby
puts message.usage.cache_creation_input_tokens
puts message.usage.cache_read_input_tokens
```